MCP servers that can't be reached drop out of a self-hosted Claude Managed Agents session: the session continues, only without their tools. To reconnect one, first correct the connection or authentication failure. For an MCP server inside your network, confirm that your Managed Agents server is allowed to reach a private address. Then send the session a message, since most failed connections are retried on each turn. Some failures are never retried and need a new session.